After a year away from work, a backend developer returns in early 2026 and asks what changed while he was gone: can AI tools now do more than small pieces of a job? Anthropic gave its account in the January 21, 2026 article "Eight trends defining how software gets built in 2026." It said that in 2025 engineering teams discovered AI could handle entire implementation workflows, meaning whole stretches of building a piece of software. Its examples were writing tests, debugging failures and navigating complex codebases. Looking ahead, Anthropic predicted that these capabilities would expand significantly in 2026. The developer has two different kinds of statement here: the 2025 part is Anthropic's description of what teams had already found, and the 2026 part was a forecast.